A language-tutoring app on `claude-opus-5-5` continues its unfinished lesson plans with a token from the previous response. One continuation comes back in a form that none of the app's handlers expect, and the developer starts gathering screenshots to explain it.

The app uses Resumable Messages, a beta feature of the Claude API enabled with the beta header `resumption-2026-10-08`. The way to report an unexpected response from it is to send support the request ID of that response.

Known failures have fixes to try first. When the API can't resume a turn, it returns an error and doesn't restart the turn. A 400 `invalid_request_error` carries a code in `error.details.error_code`, such as `resumption_token_invalid` for a malformed token. After a 429, a 5xx or a stream `error` event on a resuming request, send it again with the same token. The API bills each retry that it serves.